**`effort` and session-level model overrides**

`effort` is one of the optional keys in the `model` object (`{id, speed?, effort?, inference_geo?}`) in the Claude Managed Agents beta. When a session is created with `agent_with_overrides` and its `model` override contains `effort`, the session uses that value. Whatever `effort` the stored agent has does not pass through the override. The example below leaves `effort` out, so the session runs at the default effort level of `claude-opus-5-6`, even if the agent sets an effort of its own.

```json
"agent": {
  "type": "agent_with_overrides",
  "id": "agent_abc123",
  "model": { "id": "claude-opus-5-6" }
}
```